# Choosing tool annotations in the TypeScript Agent SDK

Annotations describe a custom tool's behavior to MCP clients. They go in the `annotations` field of `extras`, the optional fifth argument of `tool()`, and follow the `ToolAnnotations` type from `@modelcontextprotocol/sdk/types.js`. Each of the five fields is an optional hint, and a client should not treat them as a basis for security decisions. Work through these questions for each tool.

**Does it need a readable label?** Set `title`, a human-readable string that is `undefined` by default.

**Does it leave its environment unmodified?** Set `readOnlyHint: true`. The default is `false`.

**If it modifies things, is a repeated call harmless?** Set `idempotentHint: true` when calling again with the same arguments has no additional effect. It defaults to `false` and carries meaning only while `readOnlyHint` is `false`.

**Does it reach external entities?** A web search does, and `openWorldHint` already defaults to `true` for that case. Choose `false` for a closed domain such as a memory tool.

**Might it make destructive updates, or is it marked `always_ask`?** `destructiveHint: true` says the tool may perform destructive updates. Write it out explicitly on every `always_ask` tool. Although the MCP specification's default is `true`, Claude Code takes a missing value as `false` when handling `always_ask` calls, and the auto mode classifier can then approve those calls in place of your `canUseTool` callback.

An `always_ask` tool that deletes an entry from the application's own store could pass this as `extras`:

```typescript
{
  annotations: {
    title: "Delete note",
    destructiveHint: true,
    idempotentHint: true,
    openWorldHint: false,
  },
}
```